**Decision guide: keep, add, retire or rebuild eval tasks**

An eval needs upkeep like any other tool. It nears saturation when models pass almost everything in it. Rogo, which operates an AI platform for investment banks, private equity firms and other financial firms, and Optiver, a global trading firm, show how to respond.

**If your product gained a new capability,** add tasks that prove it. Rogo does this for each capability its product gains.

**If every model now passes a task,** retire it, as Rogo does. Alex Wang, Applied AI at Rogo, advises: "Treat the eval as a product, not a one-time report."

**If a model solves one of the last items that models kept failing,** plan a harder eval. Optiver reached this point when Claude Opus 5.5 correctly handled a timestamp-rounding pitfall in its market-data analysis eval. According to Rohan Mirchandani, Senior AI Engineer at Optiver, no prior model had picked up on that item during any eval. With it solved, the benchmark was near saturation, and Optiver's plan was to build a tougher eval in the same domain.

**If you are preparing your next model eval,** use the closing checklist of Anthropic's article "How to evaluate new models: four best practices from six teams." Its last item covers upkeep, and the first three cover design and scoring:

1. Begin with the inputs and standards of the real work.
2. Sweep every effort level (the setting for how much a model reasons, checks and explores before answering), choose a default and revisit it when a new model arrives.
3. Score latency, cost and variance as well as the task pass rate.
4. Retire tasks and build harder ones as saturation approaches.